**Q: My impression is that the animation prompt in Anthropic's re:Invent 2025 coding agent demo cares most about the moment the page first loads. Do I have that right?**

You do. The `<use_animations>` block of `prompts/FRONTEND_AESTHETICS_GUIDE.md`, in the archived repository `anthropics/riv2025-long-horizon-coding-agent-demo`, asks Claude to use animations and micro-interactions throughout the UI, "with particular emphasis on creating a beautifully orchestrated animation when the user first loads the page." The stated goal is to surprise and delight users when the UI is first revealed, which the guide calls a key aspect of success. The tools it names for these micro-interactions are modern CSS animations, transitions and the Web Animations API.